**How to stop a workflow run's threads**

A user clicks "Cancel" while a dynamic workflow run in Claude Managed Agents (beta, `managed-agents-2026-04-01`) has several threads at work. Those threads are `session_thread` objects that the server created as the workflow needed them. You can list, read and stream them, but neither input nor an interrupt can be addressed to one by its ID.

1. **Ask the agent to stop the run.** This is the route for halting a run's threads.
2. **Don't try archiving as a shortcut.** While the run is open, archiving one of its threads returns HTTP 400 with `error.details.error_code: "workflow_run_open"`. The exception is a thread that the server has already archived.
3. **Discard pending calls from stopped threads.** The server archives every run thread by the end of its run at the latest, and may do so earlier, once the thread returns its result or the run is finished with it. A thread that is still running or waiting on your client is stopped first. Any call from it that still awaits your answer becomes void.
4. **Close the open phase.** Each phase (a stage the workflow declares) that started will end. One still open gets `workflow_run.phase_ended` before the run's `workflow_run.status_ended`.
5. **Read the outcome.** A run stopped by the agent ends with `{"type": "stopped"}` as its `result`. Archiving the session yields the same value, and the event doesn't say which happened.
6. **Skip cleanup.** Archived threads show status `terminated`, and nothing remains for you to archive.

If the session has been archived, the final `phase_ended` and `status_ended` events do not arrive on the stream. List the session's events to read them.